# Choosing a Claude Code channel: use one or build one, one-way or two-way

Claude Code channels are MCP servers that push webhooks, alerts and chat messages into a session, so that Claude can respond to events from outside the terminal. Four questions settle what kind you need.

**Can your organization use channels?** The feature is in research preview. On a Team or Enterprise plan, the organization has to enable channels explicitly.

**Does an existing channel cover the need?** Telegram, Discord, iMessage and fakechat are included in the research preview. If you want to message Claude Code through one of them, use it and skip the build. For anything else you can write a custom channel. Custom channels aren't on the approved allowlist during the research preview, so you test one locally by starting Claude Code with `--dangerously-load-development-channels`.

**Does Claude need to answer through the channel?**

| Need | Kind of channel |
|---|---|
| Claude should see alerts, webhooks or monitoring events and act on them | One-way: it only forwards events |
| Claude should send messages back, as in a chat bridge | Two-way: it forwards events and also exposes a reply tool |

A CI failure notice suits a one-way channel, because Claude reads it and acts in the session. A conversation with a person suits a two-way channel, because the reply tool is how Claude's messages return to that person.

**Do you want to approve tool use remotely?** A channel can opt in to permission relay, which forwards Claude Code's tool approval prompts so that you can approve or deny them from a distance. This option is for a channel that has a trusted sender path.